**If I ask for "casual" copy in Tribe AI's Brand Voice plugin, the brand personality shouldn't shift, only the delivery. Correct?**

Correct. The brand-voice-enforcement skill in the Brand Voice plugin for Claude Cowork separates voice, which is who the brand is, from tone, which is how the brand speaks in a given moment. It warns against confusing the two. When a user asks for "casual" content, the skill tells Claude to adjust tone by lowering formality and raising energy. Voice is left alone, because the brand's personality stays the same. A casual request therefore moves two of the skill's three tone dimensions and does not change the brand's character.